**Is there a way to pull numbers on how much our organization's plugins are being installed and used, day by day, from the Claude API?**

Yes. The Claude API's beta organization analytics has an endpoint named Get Plugin Usage:

```
GET /v1/organizations/analytics/plugins
```

It returns usage broken down per plugin for a given day, and it covers two kinds of activity: installs of each plugin and invocations of each plugin. That lets an organization compare how often a plugin was installed with how often it was invoked on that day. The results are paginated, so a full day's data may arrive across several pages. The endpoint is part of the beta API.